The recommended memory-system prompt for Claude Fable 5 tells the model how to organize and maintain the notes that it keeps between runs. It covers file layout, what to record, what to skip and how to handle duplicates or mistakes:

```text
Store one lesson per file with a one-line summary at the top. Record corrections and confirmed approaches alike, including why they mattered. Don't save what the repo or chat history already records; update an existing note rather than creating a duplicate; delete notes that turn out to be wrong.
```